Worried that a new draft policy might contradict something already promised to staff, a people-operations manager at a manufacturer wants drafts checked against the company's existing commitments. The employment-legal plugin in Anthropic's claude-for-legal repository handles this by reading the current employee handbook during its cold-start-interview setup.

Claude reads the handbook to learn what has been promised to employees. It also picks out the policies that vary by jurisdiction, namely PTO accrual, final pay and leave, along with any state supplements, and it identifies gaps: things the handbook should cover but doesn't. One example the skill gives is a remote-first company whose handbook has no remote work policy, which Claude flags after setup with an offer to write one.

The handbook then feeds /policy-drafting and /hiring-review, so every policy draft and offer-letter check is cross-referenced against what the handbook already commits to.